Terraform refuses a plan that would delete or replace the configuration of a customer-held Enterprise Frontier Safeguards (EFS) bucket on Amazon S3, as long as the blocks remain in the setup file. The protected configuration keeps the bucket versioned (`Enabled`), turns on all four public access blocks, sets ownership to `BucketOwnerEnforced`, and encrypts by default with `aws:kms` under the setup's own key, with `bucket_key_enabled = true`. Lifecycle rules, inventories and the bucket policy get the same protection. The mechanism is one block, repeated on each resource:

```hcl
lifecycle {
  prevent_destroy = true
}
```